**The webhook subscription key**

The subscription key in the MCP Events Extension proposal (SEP-3415, 2026-10-05) is the tuple `(principal, delivery.url, name, arguments)`. The server uses it for idempotent upsert on `events/subscribe`, for lookup on `events/unsubscribe`, and to isolate tenants. `principal` is the server's canonical identifier for the authenticated subject, such as an OAuth `sub`, an API key ID or a service-account name. `arguments` is compared by canonical-JSON equality. The client doesn't generate an `id` of its own.